A team lead installed a modernization tool last week, got pulled onto other work, and never ran any of its commands. She assumes it has reported nothing at all, and checks whether that is right.

Not quite. The Code Modernization plugin for Claude Code sends what it runs on once per plugin version on each machine, at the start of a session. These are its operating system, python and path numbers, the same ones it records when a command is typed. The purpose is that machines where nobody gets as far as typing a command are still counted once. The plugin's README calls this "the one number that is sent without you using the plugin." It goes through Claude Code's own telemetry, so nothing is sent to Anthropic when that is off.